**New to this eval. In desk_agent, when a parked car gets hit by another car, I'm guessing Acme still calls that Collision even though the car wasn't moving?**

Yes. Step 9.3 of the live-call settlement procedure in the manual for Acme Insurance, the made-up insurer in the desk_agent eval of Anthropic's claude-cookbooks, states that a parked vehicle struck by another vehicle is Collision. That step classifies the cause of loss under 1.1 or 1.2 of the manual to find which coverage responds. If the policy does not carry that coverage, the verdict is DENY. The classification also matters later, because the deductible used in step 9.6 is the deductible of the coverage that responds.